**Q: Claude Tag replied "That environment or repo isn't configured for Claude Code" in our channel. Another time it said GitHub returned a 403. Where do I start?**

Both symptoms call for the same checks, in this order:

1. At `claude.ai/admin-settings/source-control`, confirm that the GitHub organization owning the repository shows **Connected** in the **GitHub** section.
2. In **Organization settings > Claude Tag**, open the channel's page from the **Channels** tab under **Claude's access**, and look for the repository in its **Claude's access** table.
3. If the 403 is on a push, pull request, or comment, confirm in that table that the repository isn't marked **Read-only**.

After granting a repository, start a fresh thread and name it in the first message. A 403 that names a GitHub Actions operation is a different error.